A solo developer building a gardening-advice bot on Claude Platform on AWS opens the Claude Console with three errands: get a key for her server, add a collaborator, and check how much her Claude Code sessions consumed. She can't find a page for any of them.

The **API keys**, **Members**, and **Claude Code** pages aren't available in the Claude Console for Claude Platform on AWS. Each errand has another home:

- Keys are handled in the AWS Console, under **Claude Platform on AWS → API keys**.
- Access for people is managed by AWS IAM, so a members list doesn't apply. Console sign-in requires an IAM role with `aws-external-anthropic:AssumeConsole`.
- Claude Code consumption shows up on the Claude Console's **Usage** page.

The first two errands take her to AWS, and the third stays in the Claude Console.